**Can someone show me a complete low-latency Claude request in Python?**

*I'm new to the Anthropic SDK and want a fast summary call, including how to print the reply.*

This Messages API call uses Claude Haiku 5.5 at `low` effort. Effort is that model's main control for speed and cost, and `low` is the fastest and cheapest level.

```python
import anthropic

client = anthropic.Anthropic()

message = client.messages.create(
    model="claude-haiku-5-5",
    max_tokens=1024,
    output_config={"effort": "low"},
    messages=[
        {
            "role": "user",
            "content": "Summarize this customer feedback in 2 sentences: [feedback text]",
        }
    ],
)
print(next(block.text for block in message.content if block.type == "text"))
```

Although the summary is only two sentences, `max_tokens=1024` leaves room for thinking. The last line walks through the blocks in `message.content` and prints the first one whose `type` is `"text"`, which is how you read the answer.